A product designer is clearing out old prototype pages that Claude made for her in Claude Code. She opens `/artifacts`, chooses to delete one, and taps `y` at the confirmation out of habit. The confirmation stays unanswered, and `n` does no better.

The keys changed in Claude Code 2.1.305 (October 20, 2026). From that release, `y` and `n` no longer answered the `/artifacts` delete confirmation, which took these keys instead:

- 1 or Enter keeps the artifact.
- 2 deletes it.
- Esc cancels.

To remove the prototype she presses 2. Enter does not confirm the deletion: it keeps the artifact, the same as pressing 1.